A physician reviewer must sign off on a case and asks where to find the proposed outcome, and whether the software could have turned the request down on its own.

The Prior Authorization Review skill (anthropics/healthcare repository) stores its proposal in the `recommendation` section of `waypoints/assessment.json`:

```json
"recommendation": {
  "decision": "APPROVE/DENY/PENDING",
  "confidence": "HIGH/MEDIUM/LOW",
  "confidence_score": 0-100,
  "rationale": "...",
  "criteria_met": "N/N",
  "gaps": [{"what": "...", "critical": true/false, "request": "..."}]
}
```

It holds the decision, a confidence level, a numeric score, the rationale, the count of criteria met and the documentation gaps. DENY appears in the structure, but the skill's README says that in default mode the AI recommends only APPROVE or PEND and never DENY, with the decision logic configurable in rubric.md. The README also says these are draft recommendations that require human review, so the physician may accept, reject or override them with documented justification.